**Add Federation Rule Workspace: which inputs go where?**

Two values identify what you are linking. The federation rule's ID is the path parameter `federation_rule_id`, so it sits in the URL: `POST /v1/organizations/federation_rules/{federation_rule_id}/workspaces`. The workspace goes in the JSON body as the string `workspace_id`, which is the tagged ID of the workspace you want the rule enabled for:

```json
{
  "workspace_id": "wrkspc_01AbCdEfGhJkLmNpQrStUvWx"
}
```

On this Claude API endpoint, `anthropic-version` is an optional string header. Authentication is still mandatory: send an OAuth access token with the `org:admin` scope, since Admin API keys are not accepted.